**One stop-reason check for both JSON output and strict tools?**

*My wrapper treats everything except `max_tokens` as success for Claude structured outputs. Good enough?*

No, turn the check around and list the values that you accept. The `stop_reason` field says why Claude stopped, and one value qualifies for each kind of output. Parse JSON output only on `end_turn`. Parse a strict tool's input, and run tools, only on `tool_use`. Any other value, `max_tokens` and `refusal` among them, means the output might not match your schema. For a JSON output in the Python SDK, where `response` is the result of `client.messages.create`:

```python
import json

if response.stop_reason == "end_turn":
    texts = [block.text for block in response.content if block.type == "text"]
    data = json.loads(texts[-1])
else:
    print(f"No usable output: {response.stop_reason}")
```